A museum is building an audio-guide companion, and its developer has filled a whiteboard with homemade boxes: one for the assistant's definition, one for each visitor conversation, one for where work executes and one for stored logins. Before wiring these together by hand, she wants to know whether Claude Platform already has such a structure.

Claude Managed Agents does. Its high-level architecture consists of four parts that fit together: agents, sessions, environments and vaults. An agent can be created, updated, versioned and archived. A session has a lifecycle with status transitions. An environment carries configuration such as cloud and networking settings. A vault holds credentials that can be added and rotated.

She can map her four boxes onto these parts. The product is documented on platform.claude.com under `https://platform.claude.com/docs/en/managed-agents/`, where the overview explains how agents, sessions, environments and vaults connect.